**Declining to answer a waiting MCP task**

A client that does not want to supply what a paused task asks for has a way out: it may leave the requests unanswered and cancel the task. Sending answers with `tasks/input_response` is a SHOULD, and declining is explicitly allowed as a MAY. This option is part of the client behavior for the persistent workflow, the one that uses Tasks, in SEP-2322 of the Model Context Protocol. That proposal, titled Multi Round-Trip Requests and created 2026-02-03, is Final and does not reflect protocol changes made afterward.